**Which auth and transport does Replit's MCP server use?**

Replit's MCP server supports OAuth 2.0 for authentication and Streamable HTTP as its transport, as stated in the Replit plugin listing in the Claude marketplace. This is the server that lets users create, update, and manage full-stack web and mobile applications from Claude in natural language. The listing adds that the server integrates with Replit's cloud development platform. OAuth 2.0 here is listed as a property of the server itself. The listing separately mentions authentication as something the generated apps come with, alongside databases and custom domains.